Claude Code cloud sessions, which run on cloud infrastructure with code from GitHub repositories, are not a replacement for local sessions in every case. Some tasks are well suited to running asynchronously in the cloud, where Claude works independently. Other tasks are best run locally, in Claude Desktop, the terminal or an IDE.